**Q: Can the replacement for our "This is a beta tunnel" MCP tunnel run alongside the old one without the names clashing?**

It's meant to run alongside it. For the new install only, use `mcp-tunnel-3` in place of `mcp-tunnel` in every step and command, and keep its files in their own directory. Then follow the Claude Enterprise Helm or Docker Compose setup through the test tool call.

Be careful with names during cleanup. A removal command that names `mcp-tunnel-3`, or that runs in its directory, acts on the new install. When you stop and remove the old one, use that install's own name, which is `mcp-tunnel` by default, and run Docker Compose commands in the old install's directory.